**The tres-invoice-bill-matching skill: purpose and ground rules**

The TRES Finance plugin for Claude Code includes a skill named tres-invoice-bill-matching. It pairs transactions in the TRES ledger with invoices and bills kept in an ERP (enterprise resource planning system), covering both accounts payable (AP) and accounts receivable (AR). A user can close an open invoice or bill against a blockchain transaction and then, optionally, push the matched entry to the connected ERP, which may be Xero, QuickBooks Online or NetSuite.

The work proceeds through seven conversational steps:

1. Verify ERP
2. Identify input
3. Fetch and suggest
4. User picks
5. Configure payment account and fiat
6. Confirm and apply
7. Loop

This sequence does not change with the starting point: a transaction hash and an invoice or bill ID lead through the same flow. Throughout, the skill instructs Claude to stay terse and to present numbered options.

Three rules protect the user's data. The first is to identify the organization: Claude is told to begin with `get_viewer` and say "You're connected to {orgName}.", since that makes mistakes recoverable when someone has the wrong token. The second is "read before write": before showing a change summary, Claude is to fetch the current state of the transaction, the invoice or bill and the payment account. The skill's reasoning is that "Surprises are worse than slow."

The third rule covers mutations, the GraphQL operations that change data. None may run without explicit approval. Claude is told to show a summary table covering Transaction, Invoice/Bill, Payment Account, Fiat alignment and Sync, to ask "Apply these changes?", and to continue only on a clear yes.